**An output format for reliable complex operations**

"Which tasks would benefit from being expressed as code?" is a question Anthropic urges agent builders to ask. Its argument, made on September 29, 2025, is that agents carrying out complex operations reliably need an output with precision, composability and unlimited reuse, and that code has all three qualities. Producing such code is something Anthropic says the Claude Agent SDK, its collection of tools for building agents on Claude Code, excels at.